**Q: I'm about to push `remoteFileDownloads` through MDM. Anything to do first, and will it beat what's in the Admin Console?**

Update all devices first, because older versions of Claude Desktop on 3P can lose settings. The key, which limits downloads from an SSH host or WSL in Code, exists since version 5.1231.0.

If MDM also sets your connection keys, put `remoteFileDownloads` beside them. On Windows and macOS, machine policy hides per-user policy.

Precedence depends on what else the profile holds. When the key is alone or beside app-behavior keys, the MDM value wins over the Admin Console. Otherwise, a bootstrap server or console configuration that omits the key wins over the MDM value.